**Progressive discovery and programmatic tool calling in MCP**

Progressive discovery and programmatic tool calling are the two patterns that Model Context Protocol (MCP) client best practices give for scaling a host application across many servers and tools. They address different questions. Progressive discovery governs *when* tool definitions enter the model's context. Programmatic tool calling governs *how* tools are invoked. A host application here means the program, such as an agent, that connects to MCP servers and makes their tools available to a model.